**`quote-build` and delivery dates**

The `quote-build` skill in Claude for Manufacturing tells Claude to check the promised delivery date against real shop load before committing to it. Its instruction ends: "Never quote a date blind." The shop schedule and load are read from a planning export, in CSV or XLSX form, that is placed in the Microsoft 365 folder.